**Briefing: the tidewick maintainer notes in the Claude Managed Agents example data**

Claude Managed Agents is Anthropic's hosted runtime for stateful, tool-using agents. A developer defines an agent and a sandboxed environment once, then runs them in sessions that persist files, tool state and conversation across turns. The tutorials for it live in the `managed_agents` directory of the anthropics/claude-cookbooks repository on GitHub, along with example data.

One file in that example data is `managed_agents/example_data/memory_distill/transcripts/00-maintainer-notes.md`. Its folder is named `transcripts`, but the file says that it is something else. Under the heading "Notes from the tidewick maintainers' channel (pasted by hand)", it opens with this line: "Not a transcript: a developer copied these out of a team chat so the memory would have them."

Tidewick is a sample project, and the notes record what its maintainers decided. Six entries carry dates, running from 2026-01-14 to 2026-03-03. They cover the minimum Python version, third-party dependencies, the format of station ids, the retirement of the 0.x text data format, daylight-saving time and the release process. The two earliest entries share a date. On 2026-01-14 the maintainers agreed that Python 3.11 stays the minimum version until at least the end of 2026, and they ruled out third-party dependencies, including in tests. The answer to a question about pytest was no, unittest only, and the notes identify this as decision record 0001.

The seventh and final entry has no date and is labeled "Open question (no decision)". It asks whether predictions should carry the station's datum in their output, and it records the maintainers' position as "Leaning yes."